Capitec's internet banking rebuild was one of the South African bank's six AI experiments. Internet banking is a second digital channel for the app-first bank, and each year Capitec had resolved to fix it without ever finding the people. The experiment carried one condition: a single engineer would do the rebuild with Claude Code, so that the bank could learn what one person and a coding agent could do together.